The Anthropic Terraform provider supports a shared set of types on Claude Platform on AWS and Claude Models on Google Cloud (Anthropic managed). These ten resources work on both, along with any data sources they have: `anthropic_workspace`, `anthropic_external_key`, `anthropic_telemetry_destination`, `anthropic_beta_agent`, `anthropic_beta_environment`, `anthropic_beta_vault`, `anthropic_beta_vault_credential`, `anthropic_skill`, `anthropic_beta_memory_store`, and `anthropic_beta_memory`. Either platform also accepts `anthropic_beta_skill`, `anthropic_beta_telemetry_destination`, `anthropic_beta_workspace`, `anthropic_compliance_settings`, and the `anthropic_models` data source. Each type with `beta_` in its name calls a beta API.